**Daloopa and Kensho: what each integration supplies to Claude**

Daloopa and Kensho are two data integrations that Claude can draw on for financial analysis, and they cover different ground. Daloopa focuses on SEC filings and company fundamentals. Kensho offers comprehensive S&P Global market data along with business relationships. Because the two supply different types of data, an analyst who knows their coverage can name the suitable one in a prompt and avoid asking Claude for data that is unavailable.